A developer building a coding agent for a game studio stopped uploading the whole chat history on every turn and began sending only new messages. She assumed the stored history would now be cached too, but she never marked anything for caching.

She is using message threads, a beta feature of the Claude Messages API enabled with the `message-threads-2026-08-12` beta header. A thread keeps a conversation on the server for a short time so that later requests can carry just the new turn. Storing the conversation is separate from caching it. A thread does not cache the prompt on her behalf, and prompt caching behaves exactly as it would with no thread at all.

The choice of where cache breakpoints go stays with her. She can send a top-level `cache_control` on every request of the thread, or attach `cache_control` to individual blocks herself.